Waiting for `content_block_stop` on every `tool_use` block is unreliable in a Claude Messages API stream, since one kind of call can leave its block open. Nothing comes after such a block in the way of further content blocks. Its arguments may also show up in a single delivery at the end of the call. Both behaviors belong to strict tool calls. To decide whether to execute a tool, check the stop reason and run the call only if it is `tool_use`.